# Worked example: checking a connector download before testing in Claude Code

A developer has built `export_orders`, an MCP tool that returns a CSV file to Claude through the experimental `io.modelcontextprotocol/files` extension. She tests the server alone with curl first and moves to Claude Code afterward.

She calls the tool the way one sends the first call of an upload: a `tools/call` request with the headers `Authorization: Bearer TOKEN`, `Content-Type: application/json`, `Accept: application/json, text/event-stream`, `MCP-Protocol-Version: 2026-07-28`, `Mcp-Method: tools/call` and `Mcp-Name: export_orders`. The name appears again as `name` in `params`, alongside this object:

```json
"_meta": {
  "io.modelcontextprotocol/protocolVersion": "2026-07-28",
  "io.modelcontextprotocol/clientInfo": {"name": "test", "version": "1"},
  "io.modelcontextprotocol/clientCapabilities": {"extensions": {
    "io.modelcontextprotocol/files": {"upload": {}, "download": {}}}}}
```

An upload test would also pass a `file` argument with `id`, `name`, `mimeType` and a real file's `size`, plus `digest` where the schema requires it, and would get an upload request back. Her call asks for an export of at least 300 bytes that doesn't repeat, and the result lists a download target with a URL. She fetches it twice:

```bash
curl --include 'URL'
curl --include --range 100-199 'URL'
```

Her URLs are single-use, so she gets a new one for the second command. The first fetch shows `200` and the whole file. The second shows `206`, a `Content-Range` header and bytes 100 to 199, which means that her storage serves parts. Storage unable to do so should answer `200` with the whole file, and Claude then can't fetch a file too large for one request.

She also confirms that the body is uncompressed, that no redirect or other status appears (either fails the download), and that both responses carry the same strong `ETag`, without which Claude might not finish a large download.